**Exports month-end-prep requests without a Zoho Books connection**

The month-end-prep skill in Anthropic's small-business plugin has a fallback for a Zoho Books ledger whose connector is not connected, meaning no Zoho Books entry works. In that case it tells Claude to ask the owner for three exports. These are the **Profit and Loss** report, the **Account Transactions** report covering all accounts for the month, and the **bank statement**.